A nonprofit's donor thank-you writer broke on October 28, 2025. A volunteer patched it by bumping the model from `claude-3-5-sonnet-20241022` to the next version up, `claude-3-7-sonnet-20250219`. It broke again in February 2026.

The patch moved from a retired model to one that had just been deprecated. On October 28, 2025, Anthropic retired both Claude Sonnet 3.5 models, `claude-3-5-sonnet-20240620` and `claude-3-5-sonnet-20241022`, which had been deprecated on August 13, 2025. On that same day it deprecated Claude Sonnet 3.7, meaning that the model still worked but had a retirement date. Claude Sonnet 3.7 was retired on February 19, 2026.

All three IDs have one recommended replacement, `claude-sonnet-5-5`, so the volunteer sets that as the model. These dates apply to Anthropic-operated platforms such as the Claude API, while partner-operated platforms set their own schedules.